The **Your own tooling** option in the **Create in AWS** step of the Claude Console's **Connect storage** dialog lists the role ARNs for Enterprise Frontier Safeguards (beta) customer-owned storage on Amazon S3. Create one IAM role per ARN, using exactly the name that the ARN contains. Each role's whole trust policy and its permissions are copied from your CloudFormation template. For the `transcripts` role, the permissions are in `TranscriptsRolePolicy`, and for the `review` role, they are in `ReviewRolePolicy`.